Range rounding in Claude Platform's Usage and Cost Analytics API (beta) moves both `starting_at` and `ending_at` down to a UTC bucket boundary, or down to the hour if `time_bucket_width` isn't set. A start of 09:40 UTC thus becomes 09:00 with no bucket width and 00:00 with `1d`. Identical timestamps can therefore describe different periods. When comparing two reads, choose a start and an end that neither read shifts, for example UTC midnight if one of them uses `1d`.